An asyncio service that labels bird-call recordings is supposed to print its whole history of Message Batches (sets of Claude requests submitted together). The developer awaited the list call and ended up holding only the first chunk of results.

In the Anthropic Python SDK's async client, `AsyncAnthropic`, the keyword chooses the outcome. Claude API list methods are paginated, and `first_page = await client.messages.batches.list(limit=20)` yields one page object. To go through the items of all pages, the call belongs in an `async for` statement, placed in a coroutine that `asyncio.run` starts:

```python
import asyncio
from anthropic import AsyncAnthropic

client = AsyncAnthropic()


async def main() -> None:
    all_batches = []
    async for batch in client.messages.batches.list(limit=20):
        all_batches.append(batch)
    print(all_batches)


asyncio.run(main())
```

The `await` form remains the right one for a screen that needs just a single page.